**How was the Oracle AI Data Platform Workbench Spark Connectors plugin tested, and did everything pass?**

Its marketplace listing says the Claude Code plugin was live-validated on the workbench `tpcds` cluster, which ran Spark 3.5.0. Not every row is marked as a pass. Out of 21 test rows, the listing reports 17 with a PASS result and 4 labeled ship-as-is, written as "17 PASS / 4 ship-as-is out of 21 test rows". The listing does not define ship-as-is or say which connectors received that label. These figures are the listing's own claim, and they apply to that cluster and that Spark version.